**What to look for when reviewing MCP server code**

Once a Model Context Protocol (MCP) server has been implemented, its code should be reviewed against a short list. The tool descriptions need to be clear, types need to cover the code fully, and errors need to be handled in a consistent way. Duplicated code should be absent, following the DRY principle. Claude gets this checklist in Phase 3, Review and Test, of mcp-builder, a skill in Anthropic's anthropics/skills GitHub repository.